**Coding system URLs in the fhir-developer skill**

The fhir-developer skill, part of Anthropic's Claude for Healthcare plugin in the anthropics/healthcare repository, is a guide to building FHIR API endpoints. It includes a table of coding systems and the URL that identifies each one in a FHIR resource. The first four entries in that table are LOINC, SNOMED CT, RxNorm and ICD-10:

| System | URL |
|---|---|
| LOINC | `http://loinc.org` |
| SNOMED CT | `http://snomed.info/sct` |
| RxNorm | `http://www.nlm.nih.gov/research/umls/rxnorm` |
| ICD-10 | `http://hl7.org/fhir/sid/icd-10` |